**When should a Claude tool loop just `break` instead of throwing or running the tool?**

Two stop reasons call for a plain `break` in a streaming beta tool runner (`client.beta.messages.toolRunner` with `stream: true`) in the TypeScript SDK. The first is `refusal`: a refusal can cut a `tool_use` block off mid-input, so that turn's tools must never run. The second is `end_turn` on a message that contains a `tool_use` block, because after a fallback that block can be the call made by the model that refused.

```typescript
const message = await messageStream.finalMessage();
const hasToolUse = message.content.some((b) => b.type === "tool_use");
if (message.stop_reason === "refusal") break;
if (hasToolUse && message.stop_reason === "end_turn") break;
```

Both lines belong in the outer loop over the runner, right after each turn completes. The `refusal` check applies whether or not the turn has a tool call, while the `end_turn` check needs `hasToolUse`.